**Can a hook's `if` condition filter on the command the Monitor tool runs, the way I do for Bash?**

Yes, from Claude Code 2.1.314 (October 30, 2026). That release changed hook `if` conditions so that a Monitor pattern is matched against the Monitor tool's shell commands, just as a Bash pattern is matched against the Bash tool's commands. These two conditions work the same way, each for its own tool:

```
Bash(tail *)
Monitor(tail *)
```

The first matches `tail` commands run by the Bash tool, and the second matches `tail` commands run by the Monitor tool.